**Does a subagent-logging hook need a matcher?**

*I assumed every hook in the Claude Agent SDK has to come with a matcher pattern. What do I put there if I only want to log finished subagents?*

Nothing. The matcher, a pattern that the SDK tests against an event's target, is optional, so a `SubagentStop` hook (the event for a subagent finishing its work) can be registered without one. In Python:

```python
options = ClaudeAgentOptions(
    hooks={"SubagentStop": [HookMatcher(hooks=[subagent_tracker])]}
)
```

In TypeScript:

```typescript
const options = {
  hooks: {
    SubagentStop: [{ hooks: [subagentTracker] }]
  }
};
```

Here `subagent_tracker` and `subagentTracker` stand for the logging callback that you write. A callback that only logs ends by returning an empty object: `return {}` in Python or `return {};` in TypeScript.